Commits, pull requests and cost per commit are productivity signals that can be connected to Claude Code usage data. Making that connection is a way for a team to show the return on what it has invested in Claude Code on Google Cloud. This approach to ROI (return on investment) is taught in the claude.com webinar "How to control costs and show ROI for Claude Code on Google Cloud".